**How to let agents name one more model on a self-hosted Claude Managed Agents server**

An agent names its model by Claude API ID, such as `claude-opus-5-6`, and the self-hosted server translates that ID for its inference provider. The work of adding a model depends on the value of `inference.provider`.

**Cloud providers (`bedrock`, `vertex`, `foundry`).** A mapping is needed when your cloud account holds the model under an ID that differs from the one the server sends. Uncomment the `model_id_overrides` lines in that provider's sample settings and map the Claude API ID to your account's ID. On Microsoft Foundry, a deployment called `team-a-opus` maps like this:

```yaml
inference:
  provider: foundry
  foundry:
    resource: my-resource
  model_id_overrides:
    claude-opus-5-6: team-a-opus
```

Both sides must be the same model, because the server builds each request for the model that the agent names.

**The `gateway` provider** (a model gateway that you run). An entry is always needed. `inference.gateway.model_map` gives the ID the gateway expects for each model an agent can name, and a model left out is refused by the server. Quote each value. With the `anthropic-messages` format, whose `url` is the whole Messages route without `{model}`:

```yaml
inference:
  gateway:
    url: "https://llm-gateway.example.com/v1/messages"
    format: anthropic-messages
    model_map:
      claude-opus-5-6: "corp-claude-opus"
      claude-sonnet-5: "corp-claude-sonnet"
```

The `vertex-raw-predict` format, for gateways that accept the `rawPredict` format of Claude Models on Google Cloud (Google managed), is stricter: no `model_map` value may contain a colon, and `url` must end in `/{model}:rawPredict`. Under that format the `credentials` block doesn't change. The server sends the gateway's own credential and obtains none from Google.